# How to Clear Account-Level Blocks in Claude Code

Some Claude Code messages concern the state of your account or your organization's rules. The steps below work through them, and they hold for the CLI, the Desktop app and cloud sessions.

1. **Look for a hold on your Claude Code account.** Two authentication errors report one:

   ```
   Your account is on hold and can't use Claude Code. View details or appeal: https://claude.ai/restricted
   Your account is on hold and can't sign in to Claude Code. View details or appeal: https://claude.ai/restricted
   ```

   Go to https://claude.ai/restricted to see the details or to appeal.

2. **Handle the other hold wordings through their own link.** `This account is on hold and can't sign in`, `This Claude Design account is on hold` and `The account signed in to Claude Design is on hold` each come with a link. Open that link to read the details or appeal.

3. **Respond to a terms update.** You may see `[ACTION REQUIRED] We've updated our Consumer Terms and Privacy Policy` or `[ACTION REQUIRED] An update to our Consumer Terms and Privacy Policy has taken effect`. The message names either the `claude` command or a link, and you use the one it names. When it also names an account, sign in to claude.ai as that account.

4. **Meet an organization's API key requirement.** For `Your organization requires an API key. Create one, or ask your admin.`, go to the `/login` prompt and pick **Create an API key** among the Console sign-in options.